A founder planning an education startup was torn between pitching to district offices and reaching individual teachers. ClassDojo offers one example of the second route. Tom Pryor, ClassDojo's Head of Product, explained in Anthropic's ClassDojo case study: "Unlike most education companies, we started small—one teacher and classroom at a time." Instead of going top-down to school districts, ClassDojo built a simple, helpful communication app that teachers, kids and families could start using right away. The case study connects this history to ClassDojo's later work with Claude: the grassroots growth gave the company a deep understanding of classroom needs and built trust with millions of users, which the case study calls essential for introducing AI responsibly. The founder noted that ClassDojo's product came first and the AI features built on that trust.